**Q: One teammate needs to start managing API keys and another has left the company. Can I handle both from Python instead of clicking around the Claude Console?**

Both are single Admin API calls under `client.organization.users`. The `developer` role can use the playground and manage API keys, so `update` takes care of the first person, and `remove` takes a member out of the organization. Each call takes the user's ID:

```python
client = anthropic.Anthropic()

# Change a member's role
user = client.organization.users.update(
    "user_01WxYzAbCdEfGhJkMnPqRsTu", role="developer"
)

# Or remove a member from the organization
removed_user = client.organization.users.remove("user_01WxYzAbCdEfGhJkMnPqRsTu")
```

In a Claude Console organization, run these with an `org:admin` access token in `ANTHROPIC_AUTH_TOKEN`, and unset `ANTHROPIC_API_KEY`, since the SDK sends the API key when both are set. Claude Enterprise organizations use the User management samples for this.